Who calls your weather function once the agent loop runs on Anthropic's infrastructure? In Claude Managed Agents (beta), your own client does, inside your own process. No SDK layer dispatches it the way the Claude Agent SDK dispatched Python `@tool` or TypeScript `tool()` functions, so the function can be plain code:

```python
def get_weather(city: str) -> str:
    return f"{city}: 18°C, clear"
```

Your client has to watch the session's events, run the function when the agent requests it, and return the output as a `user.custom_tool_result` event. The event that signals the request is `agent.custom_tool_use`.